To work out the URL of a Streamable HTTP server that you run on your own computer with the MCP Python SDK, take the address shown at startup, `http://127.0.0.1:8000`, and append the default path, `/mcp`. Since 127.0.0.1 also goes by the name localhost, and 8000 is the port that the SDK uses by default, the result is `http://localhost:8000/mcp`. Other computers have no access to it; it answers only programs running on the same machine.